**Q: Small shop here, one PHP site and one Ruby app. What do we install to talk to Claude in Microsoft Foundry, and how does Entra login work on the Ruby side?**

For PHP, Composer installs the Anthropic SDK together with Guzzle 7:

```bash
composer require "anthropic-ai/sdk" "guzzlehttp/guzzle:^7"
```

For Ruby, add the `anthropic` gem with Bundler:

```bash
bundle add anthropic
```

In Ruby, Microsoft Entra ID authentication works by handing the client a token provider, the component that supplies its access tokens. The provider that Anthropic documents for Ruby obtains those tokens from the Azure CLI. If you use that provider, install the Azure CLI too, even though the CLI is otherwise an optional prerequisite for Foundry.